The team behind an astronomy club's telescope scheduler is about to compare several Claude models from the Fable and Mythos families. Its pointing function depends on arguments that match their declared types, so any candidate without that enforcement is out.

The enforcement comes from strict tool use in the Claude API: `"strict": true` on a tool definition makes the tool's `input` follow its `input_schema` when the stop reason is `tool_use`. Three Fable models support it: claude-fable-5-2, claude-fable-5-1 and claude-fable-5. Four Mythos models support it as well: claude-mythos-5-2, claude-mythos-5-1, claude-mythos-5 and claude-mythos-preview.

All seven can stay in the comparison. The team sets the flag at the top level of the pointing tool, next to `name`, `description` and `input_schema`, and puts each ID in the request's `model` field in turn.